A ferry operator's timetable assistant is being set up so that Claude Platform encrypts its data with a key the company keeps in Azure. The developer grants Anthropic its role, switches browser tabs, runs the check, gets a failure and starts hunting for a typo in the vault settings.

There may be no typo. With customer-managed encryption keys (CMEK) on Azure Key Vault, verification can fail simply because a new role assignment is not yet in effect, and that can take a few minutes. The fix is to wait and then try again, for example by clicking **Verify** in the Claude Console. If the check still fails after the wait, the other Azure causes remain: a wrong organization tag, an unsupported key type or an AES key shorter than 256 bits, or vault network rules that block Anthropic.